A team moving from Claude for Government Web to Claude Desktop needs a replacement for any project that its members used together in the web app. Each person's import brings only the projects that person created, with the files that person added, and files added by teammates stay behind. The replacement is necessary because Claude Desktop connected to Claude for Government has no shared projects.